**How to plan a rollout of Claude Code self-hosted environments**

Self-hosted environments run Claude Code sessions on an organization's own infrastructure. The steps below reflect the public beta that Anthropic announced on August 6, 2026.

1. **Confirm eligibility.** The beta is available to organizations on Claude Team and Enterprise plans. Organizations using ZDR cannot use it, and it is off by default.
2. **Name an owning team.** Anthropic advises that a platform, developer experience or developer productivity team own setup and ongoing operation.
3. **List that team's duties.** They include building and maintaining the runner image and updating runners, which are the long-lived processes that pick up sessions. Running the orchestrator is also on the list if on-demand mode is chosen.
4. **Decide what to pre-install.** Compilers, SDKs and internal CLIs can be placed in the environment in advance, so that every session starts ready to build.
5. **Choose a runner mode.** In fixed mode, the organization keeps a set number of runners running and sessions are distributed across them. The other mode, on-demand, relies on the orchestrator to start and stop runners.
6. **Set up the environment once.** Sessions from all supported surfaces route to the same environment, so a single setup works wherever a team member starts a session.